**An old note disappears and a new sign-off will not save**

After her organization moved to a HIPAA-ready Enterprise plan, an engineer on a facilities-maintenance app notices two things in claude.ai. A note she wrote on a security control last quarter is no longer visible, and her new sign-off on that control is refused.

Both symptoms can share one cause. Her sign-off is an attestation on the Security posture page, and the note is its comment, the written answer saved with it. Some data-handling settings, such as those of a HIPAA-ready Enterprise plan, can stop an organization from saving comments.

A comment saved before those settings applied stays stored, but the page hides it. To protect the hidden comment, the page usually refuses to save when someone attests to that control again. The refusal is usual and not guaranteed: a save that goes through can delete the comment.